The Zoho Desk MCP connector, an integration on the Claude marketplace that lets AI assistants work with customer support data in natural language, can change records as well as read them. Its listing states that it can create, update, assign, and manage support tickets and related records. This ability carries a condition: the connector can take these actions only with the required permissions.